**Claude Opus 4.6 and upfront exploration**

With Claude Opus 4.6, expect more investigation before action than previous models performed, and expect it most at higher settings of the `effort` parameter, which guides thinking depth. The early groundwork often helps optimize the final result. The downside is that Claude Opus 4.6 might gather extensive context, or chase multiple research threads, without being prompted to do either. Any prompt text written to make an earlier model more thorough should be tuned when moving to this model.